**Is a Claude batch all-or-nothing?**

*I assumed a Message Batch either passes or fails as a unit, like a database transaction. Correct?*

That isn't how the Message Batches API works. Each Messages request in a batch is handled independently, and once processing has ended, every request has its own result. A result has one of four types:

- `succeeded`: the request was successful, and the result includes the message.
- `errored`: an error occurred and no message was created.
- `canceled`: the user canceled the batch before this request could be sent to the model.
- `expired`: the batch reached its 24-hour expiration before this request could be sent to the model.

One batch can therefore mix types. You aren't billed for `errored`, `canceled` or `expired` requests.